**A token count larger than the cap**

Diego tracks spending for a legal-drafting tool. One call had `max_tokens` set to 1024, yet its reported output was well above that, and it ran longer than the configured timeout. He suspects a metering bug.

His client uses `betaAutoResumeMiddleware`, the beta middleware in the Anthropic TypeScript SDK that resumes a turn that stopped early and returns it as one response. One call can therefore cover several requests. Both `max_tokens` and `timeout` apply to each request, not to the whole turn. The `usage` field is the total of the turn, which explains the larger number.

One exception matters for his dashboard. If more than one model served the turn, `usage` covers only the last model. In that case Diego should read `usage.iterations`, which covers all the models that served the turn.